By default, every time bucket in the legacy Claude Enterprise report `GET /v1/organizations/analytics/usage_report` carries a single token total. A caller can split that total by `model`, `product`, `speed`, `context_window`, `inference_geo`, `rbac_group_id` or `slack_channel_id`, or by the two dimensions for Claude Tag (Claude in Slack), `claude_tag_category` and `claude_tag_user_id`. One or more of these names go in the `group_by[]` query parameter, and no bucket shows more than its top 100 groups.

```http
GET /v1/organizations/analytics/usage_report?starting_at=2026-03-01T00:00:00Z&group_by[]=speed
```